**Keeping MCP tunnel certificate signing portable across OpenSSL versions**

One signing command should work whether the host has OpenSSL 1.1.x or 3.0+. That rules out `-copy_extensions`, which is limited to OpenSSL 3.0 and later. The manual Docker Compose flow for MCP tunnels on Claude Platform (research preview) first creates an RSA 2048 key at `data/tls.key` and a signing request with `-subj "/CN=${TUNNEL_DOMAIN}"`. It then signs the request and reads the extensions from a separate file with `-extfile`:

```bash
openssl x509 -req -in /tmp/server.csr \
  -CA data/ca.crt -CAkey data/ca.key -CAcreateserial \
  -out data/tls.crt -days 90 \
  -extfile data/tls.ext
```